**Letting only some users write through the remote Microsoft 365 connector**

Everyone in a tenant can read through the remote Microsoft 365 connector in Claude Desktop on 3P while only chosen people write. An administrator holding at least the Cloud Application Administrator role leaves read scopes approved tenant-wide, revokes all tenant-wide write scopes, and records consent person by person. Each grant names client application `07c030f6-5743-41b7-ba00-0a6e85f37c17`, the Microsoft Graph resource, and that person's write scopes. Someone with an existing grant on the **User consent** tab needs it updated, because Microsoft's script assumes there is none. Microsoft calls the procedure "Grant consent on behalf of a single user."